**Q: My Claude Code hook isn't behaving the way I expect and I have no visibility into it. Where are the logs?**

Start Claude Code in debug mode. The hook-development skill from the plugin-dev plugin gives this command for debugging hooks:

```bash
claude --debug
```

The skill names four things to look for in debug mode: hook registration, execution logs, input/output JSON, and timing information. Hooks receive JSON on stdin and can return JSON output, so the input/output JSON shows the data going into and coming out of your hook. Debug mode is also where syntax errors found during Claude Code's startup validation of hooks are reported.